Testers at an insurance-quote comparison site need a stable target. The developers adjust the site's Claude Managed Agents assistant several times a day, and the testers' results shift under them. Live traffic, meanwhile, should always get the newest edit.

One agent serves both groups. With the Anthropic Terraform provider, every change to an `anthropic_beta_agent`, a resource that calls a beta API, publishes a new version. The `version` attribute begins at 1 and goes up with each apply that changes the agent. Terraform can read the current number, for an agent labelled `quotes`, as:

```hcl
anthropic_beta_agent.quotes.version
```

Live sessions name only the agent's ID, which makes them use the latest version. Test sessions name the ID and a version, and they stay on that version. The testers note the number under review and start their sessions with it.